The Kubernetes MCP Server's listing in the Claude plugin marketplace on claude.com describes how to check that the server has connected to a cluster: the user asks Claude to list their pods or to create a test deployment. If errors appear, the listing says to open a standard terminal and run this command:

```
kubectl get pods
```

The result shows whether the user can connect to the cluster without credentials issues.